A homework-help startup wants Claude to check statistics answers by running calculations. The team has begun building its own locked-down machine to run whatever script Claude writes, plus a loop to pass output back.

The Claude API's code execution tool replaces that project. It lets Claude run code in a secure, sandboxed container. It is a server-side tool, which means it runs on Anthropic's infrastructure. A user-defined tool works differently: the developer's own code executes it and sends back the result. With code execution, the startup executes nothing client-side.

The team includes this definition in the request's `tools` array, and Claude handles the rest:

```json
{
  "type": "code_execution_20260120",
  "name": "code_execution"
}
```

The home-built machine and the loop that fed it are no longer needed for these calculations.